Eval cases for a Claude-powered city-transit help bot carry a first tag such as fares, routes or accessibility. Its developer needs to divide them into a group to study and a group to leave unread.

For eval hill-climbing, the split is drawn at random and stratified by `tags[0]`, so each category is represented in both slices. Baseline score is never the basis. The studied slice, train, should be large enough to hold a handful to a couple dozen failures, enough to show a pattern. The analyzer, the step that reads transcripts and proposes changes, can still focus on those failures within train.

One check follows the baseline, the run of the unmodified bot. The train and test means should agree within noise. If they don't, the developer re-draws the split before round 1. After that it stays fixed.